Page-token pagination, built on `next_page` and `page`, is the scheme that the Compliance API uses for List projects and List project attachments (Claude Enterprise only). Each response includes `next_page`, an opaque token, and the following request carries it unchanged in the `page` query parameter. Chats and the Activity Feed work differently and use `first_id`/`last_id` cursors. This cURL request fetches a later page of attachments with a Compliance Access Key:

```bash
curl --fail-with-body -sS -G \
  "https://api.anthropic.com/v1/compliance/apps/projects/claude_proj_01KGp4eZNug9ri4kE35RSppq/attachments" \
  -H "x-api-key: $ANTHROPIC_COMPLIANCE_ACCESS_KEY" \
  -H "anthropic-version: 2026-10-21" \
  --data-urlencode "page=$NEXT_PAGE"
```